**Q: We ship a library that many organizations run against Claude Mythos 5.2. Is there one replacement for forced `tool_choice` that works everywhere?**

The common part is `tool_choice` set to `auto` plus an explicit instruction to call the tool, since Claude Mythos 5.2 returns a 400 error for the forced types `any` and `tool`. What you add depends on the organization.

Normally, mark the tools `strict: true` (strict tool use), or switch to JSON outputs. In an organization with customer-managed encryption keys, Claude Mythos 5.2 offers neither strict tool use nor JSON outputs. That path keeps `auto` and the instruction, and your code validates the tool input itself. A library serving both kinds of organization needs that validation path available.